**Several coordinated Claude Code sessions that message each other**

Claude Code can run several independent sessions that exchange messages among themselves while a team lead coordinates them. The user isn't limited to talking to the lead, because every one of those sessions, known as teammates, is open to direct interaction. This arrangement is called agent teams. It stays off until you enable it, since agent teams are an experimental feature that is disabled by default.